A long gap between two phases looks like a slow tool handler in the client, so the developer reaches for that code. The gap could equally come from a dependency the agent wrote into its plan, which no timestamp in Claude Managed Agents (beta) reveals, as event timings record when phases and threads ran and nothing about what held them. Reading the run's dynamic workflow comes before changing either the agent or the client code. It takes a paid turn, and the free phase and thread information is read ahead of it.